A freelance developer wants to decide which parts of planning a client kickoff meeting to give to AI. She treats the chat with Claude like a form: she pastes her goal, her task list and her verdict on each item, reads one reply and leaves. The resulting plan contains only what she already thought. The Delegation exercise in Claude Academy's AI Fluency Framework Foundations course advises otherwise. When discussing a delegation plan (a division of work between you and AI) with Claude, have an actual back-and-forth conversation instead of just making statements or listing answers. The reason is that the person and the AI may each see something the other doesn't. She can share her idea of a good meeting, ask Claude what work she may have missed, respond to its suggestions and explain where she disagrees.